Quick entry in Claude Desktop, which opens Claude from any app on a Mac, has three system requirements. Its features need macOS 12 or later. Voice dictation, which transcribes a spoken message in real time, needs macOS 14 or later. Claude Desktop must also be installed and running, though running in the background is enough and the Claude window doesn't have to be visible.